Port 8080 is free, the stack is up, and the author of a guitar-practice scheduling agent wants the browser login to start working on her laptop. She is unsure how to tell Docker Compose to include it.

The console of a self-hosted Claude Managed Agents server needs single sign-on, and the release's mock sign-in provider supplies it on the development stack. In the terminal she keeps for `docker compose`, she lists both Compose files and restarts:

```bash
export COMPOSE_FILE=docker-compose.yml:docker-compose.oidc.yml
docker compose up --build -d
```

The `export` line holds only in the terminal where it ran. Whenever she opens another terminal for `docker compose`, she runs that line again there.

Only throwaway data should go into this setup. The mock provider gives an administrator's token to whoever reaches it, including sandbox containers on Docker Desktop and, under some Docker Engine releases before 28.3.3, machines on her network.